Claude for M365 gives each open workbook its own Claude pane, but workbooks opened in the same instance of Excel share one Excel process. Every pane sends its commands to that process. Office queues the command batches it receives, up to 50 at a time, and more batches cause errors. When the computer runs short of CPU or memory, the wait grows, and Excel can stall or crash.